When an agent project needs lower-level control over memory, context and sessions, the builders do not have to write their own agent loop. The team at Outtake, maker of the Recon Agent autonomous cyber investigator, advises against rebuilding that loop and recommends a two-stage path for fitting the agent's supporting harness to the workload. Fast validation of assumptions comes first and happens in Claude Code. Once the finer control becomes necessary, the step Outtake recommends is graduating to the Claude Agent SDK.